A support engineer runs several Linux bots at once, and when one misbehaves his logs do not show which Zoom session it was in or who was hosting.

Those details live on the session object. The Zoom plugin for Claude, part of Anthropic's knowledge-work-plugins repository, shows that in the Zoom Video SDK for Linux `IZoomVideoSDKSession` exposes four getters: `getSessionName()`, `getSessionID()`, `getSessionPassword()` and `getSessionHost()`. The session itself comes from `getSessionInfo()` on the top-level `IZoomVideoSDK` object, and the plugin's example stores each result as a `const char*`:

```cpp
IZoomVideoSDKSession* session = video_sdk_obj->getSessionInfo();

const char* sessionName = session->getSessionName();
const char* sessionID = session->getSessionID();
const char* sessionPassword = session->getSessionPassword();
const char* sessionHost = session->getSessionHost();
```

For his logs, the name, ID and host getters supply the values he was missing.